**Availability reference: where Claude's thinking runs and how it is priced there**

Thinking, the feature in which Claude reasons before it answers, is supported on twenty models. They are grouped here by family.

| Family | Model IDs |
| --- | --- |
| Fable | `claude-fable-5-2`, `claude-fable-5-1`, `claude-fable-5` |
| Mythos | `claude-mythos-5-2`, `claude-mythos-5-1`, `claude-mythos-5`, `claude-mythos-preview` |
| Opus | `claude-opus-5-6`, `claude-opus-5-5`, `claude-opus-5`, `claude-opus-4-8`, `claude-opus-4-7`, `claude-opus-4-6`, `claude-opus-4-5-20251101` |
| Sonnet | `claude-sonnet-5-6`, `claude-sonnet-5-5`, `claude-sonnet-5`, `claude-sonnet-4-6` |
| Haiku | `claude-haiku-5-5`, `claude-haiku-4-5-20251001` |

Seven platforms carry the feature, each with stable status:

- Claude API
- Amazon Bedrock
- Amazon Bedrock (bedrock-runtime)
- Claude Platform on AWS
- Claude Models on Google Cloud (Anthropic managed)
- Claude Models on Google Cloud (Google managed)
- Microsoft Foundry

Zero data retention (ZDR) is available for thinking. Covered Models are subject to restrictions under it.

Choosing among these models affects thinking costs in two ways. The first is the token price. Because thinking has no price of its own, it costs whatever the chosen model charges: the output rate for tokens spent thinking, and the input rate for earlier thinking blocks that remain in the context.

The second is retention. Models differ in whether they keep thinking blocks from previous turns. A block that is kept is counted as input at the length of the full thinking, even when the application only ever saw a short summary of it. A block that the API strips or drops is not billed at all. A developer estimating a multi-turn conversation therefore needs both the model's rates and its block-keeping behavior.